The post-idle status-write race in Claude Managed Agents is a timing gap between the SSE (server-sent events) stream and the session's queryable status. The stream emits `session.status_idle` slightly before the status that you can query reflects the change. A client that breaks on the idle event and at once calls `sessions.delete()` or `sessions.archive()` will intermittently receive a 400 with the message "cannot delete/archive while running."